# Design note: what happens on the GitHub side of Claude Code Review

Claude Code Review splits control between admins on claude.ai and developers on GitHub. The review level, the **Review runs** setting that times reviews, and the list of repositories that get reviews all belong to an Owner or Claude Ship admin, and developers ask them for changes.

Developers act through files and comments. Committing `REVIEW.md` and `CLAUDE.md` files changes what reviews flag, such as by adding a check. Commenting `@claude review` with write access requests a review. Commenting `@claude review always` subscribes one pull request to a review on each push, which is handy in a repository set to Manual. That subscription is limited to pull requests that are neither drafts nor from forks.

Tip comments tell developers why a review didn't start. A tip is a short comment from Claude on the pull request that gives the reason and the next step. Claude posts one in four situations while **Show tips on pull requests** is on:

1. In a Manual repository, the tip shows how a comment requests a review.
2. On a pull request from a fork, it says that a maintainer can request the review.
3. After a bot comments `@claude review`, or a person without write access comments it on someone else's pull request, it explains who can request a review.
4. When the GitHub organization isn't linked to the Claude organization, it reports that reviews are paused and describes how to link it.

The setting starts switched on. Turning it off stops these comments.